An engineering manager has several half-working internal experiments for making code changes with language models, and none is reliable. She wants to know how another company got from that stage to a single tool.

According to Niklas Gustavsson, Spotify's Chief Architect and VP of Engineering, speaking on Office Hours with Boris Cherny, Spotify changed its method in two ways. It applied LLMs as a judge, using a model to check that the output was as intended, and it decomposed the problem in various ways. After many iterations and many internal hacks, Spotify consolidated the work into the tool now called Honk.

The original Honk was not built on Claude. Gustavsson described it as "more a bunch of homegrown things," and as the first sign that this was a problem Spotify could actually solve.